**Claude Ultra and Claude Max compared**

Anthropic described two Claude subscription plans side by side on October 30, 2026: Ultra, which was formerly called Max 20x, and Max. Usage on both is measured against Claude's Pro plan, so each allowance is a multiple of what Pro includes.

| | Ultra | Max |
|---|---|---|
| Monthly price | $200 on the web | $100 |
| Usage every week | 10 times Pro's | Five times Pro's |
| Usage every five hours | No five-hour limit for verified accounts | Five times Pro's |
| Claude Code | Included | Included |
| Priority access to new models and features | Included | Included |
| Monthly API credits | Included | Included |

On price and weekly usage, the two plans keep the same ratio. Ultra's $200 web price is double the $100 that Max costs, and 10 times Pro's weekly usage is double the five times that Max provides.

The five-hour window is where they differ in kind. Max applies its multiple of five to that window as well as to the week. Ultra drops the five-hour limit, but only for verified accounts: if an Ultra account isn't verified yet, a temporary limit applies. Anthropic also warns that additional usage limits may apply on Ultra.

The last three rows of the table do not separate the plans, because Claude Code, priority access to new models and features, and monthly API credits come with either one.